An administrator at a training company, Mei, was asked to pull the lists that record eligibility and save one to disk with the team's Rust tool. She assumed she would have to loop over every user profile and ask for each person's lists.

No loop is needed in the Anthropic Rust SDK. The beta client `client.beta().user_profiles().eligibility_lists()` sits under user profiles, but its paths contain no `user_profile_id`. It has three methods, all using `GET`:

- `list(EligibilityListListParams)` calls `/v1/user_profiles/eligibility_lists` and returns `Page<BetaEligibilityList>`.
- `retrieve(EligibilityListRetrieveParams)` calls `/v1/user_profiles/eligibility_lists/{eligibility_list_id}` and returns `BetaEligibilityList`.
- `download(EligibilityListDownloadParams)` calls `/v1/user_profiles/eligibility_lists/{eligibility_list_id}/content` and returns `ByteStream`.

```rust
// params: EligibilityListDownloadParams
client.beta().user_profiles().eligibility_lists().download(params).await
```

For the file on disk, Mei uses `download`, since it returns the list's content as bytes.